**Telling Workspace, key and user profile IDs apart**

A string like `wrkspc_01AbCdEfGhJkLmNpQrStUvWx` fills the `id` field in the sample reply to the Claude API's Update Workspace call and identifies the Workspace itself. In the same reply, a value starting `ekey_` sits in `external_key_id`, which refers to a customer-managed encryption key (CMEK) configuration, and a value starting `uprof_` sits in `user_profile_id`, the attached user profile. The object labels itself through `"type": "workspace"`. The `ekey_` form has an exception on Claude Platform on AWS, where an AWS KMS key is given by its ARN.